# Troubleshooting regulatory briefs in Claude Cowork

An applicability brief is the document Claude drafts to show which provisions of a regulation apply to your company. The entries below cover setup and draft-quality problems.

**A scheduled task cannot reach a folder on my computer.**
A scheduled task can use a local folder only while the computer is on and awake with the Claude desktop app open. Also check folder access. If the task watches `Regulatory/Watch` for new files and reads policies from `Regulatory/EU-AI-Act`, give Claude access to the parent `Regulatory` folder.

**I don't know where to create the scheduled task.**
Either ask Claude to set one up or open **Scheduled** in the sidebar.

**Claude isn't working with one of my tools.**
Each tool that you want Claude to use takes its own connector. Google Drive, Microsoft 365 and CoCounsel Legal (Thomson Reuters) are examples for regulatory work. You control the permissions and access.

**The Regulatory Legal plugin isn't available.**
When an admin manages plugins, it may not be available yet. Skip it: a plain prompt asking for the compliance brief works without the plugin.

**The brief doesn't read like our team's briefs.**
Put a past applicability brief that you like into the working folder. Claude follows its structure and voice.

**I can't tell which conclusions to review first.**
Add this instruction to the prompt:

```
flag any provision where you're not sure it applies to us
```

The flagged provisions are the applicability calls to examine first when you review the draft.